`af` is a command-line tool integrated into the Data Engineering plugin in the Claude plugin marketplace. It lets a user interact with Apache Airflow instances from the terminal. The plugin's listing names four tasks it handles: listing DAGs (Airflow's pipeline definitions), triggering runs, diagnosing failures, and managing connections.